A plant with no connectors at all can still complete setup of Claude for Manufacturing, because the setup skill needs none. What that setup leaves behind is a memory block called Plant context, which holds among other things the commercial rates the plant has confirmed, and a config profile page rendered for the user. Both are written by the plugin's `onboarding` skill.